Mira builds a reading-club app that sends an entire novel to Claude with every question, and her manager wants real timings before approving any rework. The feature that fits is prompt caching in the Claude API, which stores prompt context so later requests reuse it. She turns it on by adding `"cache_control": {"type": "ephemeral"}` to the text block that holds the book.

A Claude Cookbook tutorial published August 14, 2024 gives her a benchmark. It ran `claude-sonnet-4-5` through the Anthropic Python SDK on Pride and Prejudice, about 187,000 tokens, and asked only for the title. The call without caching took 6.86 seconds. The first cached call, which created the cache, took 5.96 seconds. The second cached call, which read from the cache, took 3.66 seconds, 1.9x faster than the non-cached call. The output was kept short because prompt caching only affects input processing time.